**`Role` in MCP 2026-07-28**

`Role` is a type in the Model Context Protocol (MCP) schema, version 2026-07-28, that represents the sender or recipient of messages and data in a conversation. It is a union of exactly two string literals, `"user"` and `"assistant"`, and the definition lists no other values.

```typescript
Role: "user" | "assistant"
```